A reviewer who opens a flagged message in Enterprise Frontier Safeguards (beta) may find a placeholder where an image or document was sent, no thinking blocks, and redacted MCP server tokens. These differences are expected. Anthropic strips thinking blocks and redacts the tokens, and attached images or documents can be shown as placeholders. The file in question is the Transcript, the JSON record of one message in a Safety Case, and it is meant to be readable without being an exact reproduction.